`AWS_BEARER_TOKEN_BEDROCK` is the environment variable through which a Claude Security GitHub Action workflow can use a Bedrock API key. A key that has an expiry can replace the AWS sign-in step, which is otherwise `aws-actions/configure-aws-credentials@v4`. The variable is set in `env:` from a secret, and the action's `aws_region` input is set as well.